# Decision guide: limiting Claude's tools in the Claude Code desktop app

Three keys control what Claude can do in the desktop app's Browser pane and iOS Simulator pane. Each one is scoped to managed settings, meaning the settings an organization deploys, and each is read by the desktop app and ignored by the terminal CLI. The choice depends on which pane you want to restrict and whether people should be restricted too.

**People may browse external sites, but Claude should stay off them.** Choose `browserExternalPageTools`. External browsing remains available to people, and Claude's tools can't read or act on external pages.

```json
{
  "browserExternalPageTools": "disabled"
}
```

**Nobody should browse external sites.** Choose `disableBrowserExternalNavigation` with the value `true`. It blocks people and Claude equally. Its reach extends past the Code tab: the built-in browser in Cowork and chat is switched off for both as well.

**Claude should not operate the iOS Simulator.** Choose `disableMobileSimulatorTools`.

```json
{
  "disableMobileSimulatorTools": true
}
```

Claude loses its tools for the iOS Simulator pane, people keep manual use of the pane, and no one can re-enable the tools from inside the app. The JSON Boolean `true` is the only value that takes effect.

**Each person should decide about simulator tools.** Leave `disableMobileSimulatorTools` unset, which is the default, or set it to `false`. Claude's simulator tools then follow each person's settings toggle in the desktop app, unless another organization setting turns them off.